**I tried `prependPlugins` in my project's Claude Code settings, then through `--settings`, and neither did anything. I thought settings keys worked in any file?**

These ones don't. Claude Code ignores both `prependPlugins` and `appendPlugins`, the keys that order managed plugins' mods around user-installed mods, in project settings, in local settings, and in a file passed with `--settings`.

It does read them from managed settings, which your organization deploys. It also reads them from user settings (`~/.claude/settings.json`), but only when two conditions hold together: the machine has no managed settings and no `managed-mcp.json` file, and the session's credential isn't a Team or Enterprise `/login`. If either condition fails, the keys in user settings aren't read.